Finding out what a blood marker measures, or what its published reference ranges are, is a lookup that the Bloodwork plugin for Claude handles through the Bloodwork reference. The same lookup can return the tests in a panel and the tests that are followed for a condition. Of the plugin's two skills, the one responsible for these questions is `bloodwork-reference`.